`content_scan` is an object in the example 200 response of the Claude API's Get Plugin Version endpoint, part of the Plugins API that only Claude Enterprise organizations can use. It has three fields: `status`, `assessment` and `reason`. The example gives `status` as `"completed"`, `assessment` as `"warn"` and `reason` as `"credential_exposure"`:

```json
{
  "content_scan": {
    "assessment": "warn",
    "reason": "credential_exposure",
    "status": "completed"
  }
}
```